**Q: On a Claude Code self-hosted runner, can I choose the folder a repository lives in, rather than taking the path it gets under the base folder?**

A: Yes. Claude Code 2.1.328 added `--repository-folder` to the self-hosted runner. It names the folder that sessions use for a repository at `--capacity 1`, in place of the repository's path under the base folder, which can't be a symbolic link.

A related change shipped in the same release. Self-hosted runners at `--capacity 1` refuse a session earlier when the path of a repository that the session pushes to is a symbolic link. Both items, as introduced in 2.1.328, are tied to `--capacity 1`.